**I use a fairly obscure terminal emulator and Claude Code's fullscreen mode looks glitchy. Is it supposed to work everywhere, and who do I tell?**

It isn't guaranteed to work everywhere. Fullscreen rendering in Claude Code is a research preview feature that has been tested on common terminal emulators, so less common terminals or unusual configurations may show rendering issues.

You have two ways to report a problem. Run `/feedback` inside Claude Code, or open an issue on the claude-code GitHub repo at https://github.com/anthropics/claude-code/issues. Either way, state your terminal emulator's name and version. In the meantime, `/tui default` returns you to the classic renderer.